`inference_geo` is a key in the `model` config of a Claude Managed Agents agent (beta), placed alongside `effort` and `speed`. It accepts two values, `"global"` and `"us"`. This Python SDK call (`anthropic>=0.121.0`) creates an agent whose model requests are pinned to US inference:

```python
import anthropic

client = anthropic.Anthropic()
researcher = client.beta.agents.create(
    name="us_records_analyst",
    model={"id": "claude-sonnet-5-5", "inference_geo": "us"},
    system="You answer questions about the records you are given, concisely.",
    tools=[{"type": "agent_toolset_20260401"}],
    betas=["managed-agents-2026-04-01"],
)
```

The value must be permitted by the workspace's residency policy.